An administrator in Claude for Government turns a product on for a directory group, yet the group's on has no effect. One cause is an explicit off saved at the tenant or organization level of the Config page, which outranks the group's value for a product switch, the kind of setting that turns a whole product on or off. The fix is to reset the setting at that level so it is unset, and keep it on only for the group. This is the way to limit a switch that is off until enabled, such as **Claude Code**, to one group.